The `seo-ai-visibility` skill's catalog refresh, in Anthropic's Small Business plugin, applies product rewrites in batches of 20 to 25, and every batch needs its own yes from the owner. Before the first batch, Claude is to show three full before-and-after examples and get agreement on the pattern. The skill explains that a pattern which looked fine on three samples and is wrong across 400 products is "a very long afternoon of undo," whereas fixing the approach on three products costs nothing.